Adding a phrase like "please use DCF skill" to the end of a prompt guarantees that Claude applies that particular Skill. The instruction is optional. Asking for "comps analysis for ABC Corp" is enough for Claude to pick the comps analysis Skill on its own, and "Create a DCF model for Company XYZ" leads it to the discounted cash flow modeling Skill. Both automatic selection and explicit naming apply to the Claude for Financial Services Skills, a research preview for users who join the waitlist.